Among 5-series Claude models, the web fetch tool on Claude Platform, which retrieves webpages and PDFs by URL, supports thirteen:

* Fable: `claude-fable-5-2`, `claude-fable-5-1`, `claude-fable-5`
* Mythos: `claude-mythos-5-2`, `claude-mythos-5-1`, `claude-mythos-5`
* Opus: `claude-opus-5-6`, `claude-opus-5-5`, `claude-opus-5`
* Sonnet: `claude-sonnet-5-6`, `claude-sonnet-5-5`, `claude-sonnet-5`
* Haiku: `claude-haiku-5-5`

Claude Mythos Preview, with the ID `claude-mythos-preview`, is supported as well.